**Autocomplete shows no `.fallbacksDefault()` on my `MessageCreateParams` builder. I'm on `client.messages()`, calling Claude Fable 5.2 from Java.**

You are holding the non-beta builder. The server-side `fallbacks` parameter, which keeps a refused request from simply stopping, belongs to the beta messages call. The Claude Java SDK defines `MessageCreateParams` twice, so switch your import to `com.anthropic.models.beta.messages.MessageCreateParams` and send the request through `client.beta().messages()`.

Two calls are needed on that beta builder, one for the parameter and one for the beta header `server-side-fallback-2026-07-01`:

```java
// on the beta MessageCreateParams.builder()
.fallbacksDefault()
.addBeta(AnthropicBeta.SERVER_SIDE_FALLBACK_2026_07_01)
```

`AnthropicBeta` holds the beta-flag constants and lives in `com.anthropic.models.beta`. New `claude-fable-5-2` code should include both lines by default.